**How long a pause can a session survive?**

Gareth, an engineering manager, notices that his developers' Claude Code sessions slow down after coffee breaks. He asks whether the reuse of earlier processing can be set to last twenty minutes.

The control is the prompt cache's time to live (TTL), which determines how long a gap the cache survives. The API offers exactly two. One is five minutes. The other is one hour, which keeps the cache warm through longer breaks but charges a higher rate for cache writes.

On Claude Code v2.1.242 or later, Gareth can choose the TTL for the main conversation with the `promptCacheTtl` setting or an environment variable:

```
CLAUDE_CODE_PROMPT_CACHE_TTL=1h
```

Each control takes `5m` or `1h`, and Claude Code ignores any other value, so twenty minutes isn't available.